# How to check, stop and restart a pull request watch in Claude Code

A watch is the ongoing work that Claude does on your pull request after the `/ship` review, or after you type `/steward`. It runs inside your Claude Code session, so you control it from the prompt. The commands need Claude Code v2.1.333 or later for GitHub, and v2.1.348 or later for GitLab, Bitbucket and Azure DevOps.

**1. See whether it's running.** In a terminal, wait until the review is done and Claude is idle, then type:

```text
/tasks
```

A running watch is listed as a scheduled task with a name that begins `/steward --tend`. When a watch has ended, look for a line that starts `Stopped watching`.

**2. Stop it on purpose.** Go to the session that runs the watch and type:

```text
/ship stop
```

When Claude is in the middle of a turn, the watch ends only once that turn finishes. Any commit that Claude pushes or comment that it posts during the turn still reaches the pull request. Press `Esc` if you want the turn to stop as well.

**3. Avoid stopping it by accident.** In a terminal, a single press of `Esc` or `Ctrl+C` can end the watch, whether you're at the prompt or Claude is working, and nothing asks you to confirm. In the Desktop app, stopping Claude can end the watch too.

**4. Start it again.** Type `/steward`, and repeat any base branch or review bot that you named the first time. For a bot called `my-lint-bot`, that looks like this:

```text
/steward +my-lint-bot
```